# Blameless review of a sample incident: a release job collides with its own plugin

This invented incident illustrates retry behavior in the Plugins API, which is limited to Claude Enterprise organizations (no Claude Console organizations, none with HIPAA readiness enabled).

**The job.** A pipeline ran this Python SDK call, which sends `POST /v1/organizations/plugins`:

```python
client = anthropic.Anthropic()

with open("dist/sales-toolkit.zip", "rb") as archive:
    plugin = client.organization.plugins.create(
        files=[archive],
        release_notes="First release",
    )
```

The call itself was sound. An open archive is a valid `files` entry. Individual files need `(filename, file)` tuples, such as `(".claude-plugin/plugin.json", manifest)`, because a bare file object is sent under its base name alone.

**Sequence.** The run ended in a `5xx`. An engineer assumed that nothing existed and started the job again, which returned `409` `plugin_name_taken`: the name was already in use in that marketplace.

**Gaps found**

1. Nobody checked whether the upload was stored. After a `5xx` other than `503` `registration_pending`, the plugin might have been created.
2. The team counted one attempt per run, although the SDK can resend a failed upload by itself.
3. The job treated all `5xx` responses alike. A `503` with `registration_pending` means that the plugin exists with incomplete registration. The create request is not to be resent, and the same files go up as a version of `details.plugin_id` through `POST /v1/organizations/plugins/{plugin_id}/versions`.

**Resolution.** Because an earlier attempt might have created the plugin, the team first found out whether that upload was stored. It was.

**Rule adopted for name conflicts.** The plugin in `details.plugin_id` might be someone else's work, so it receives a version only when it is the plugin that the team meant to update. In every other case, including a response with no `details.plugin_id`, the manifest `name` is changed and the upload goes out under the new name.